**My inbox is a mess, with piles of unread mail and threads that go on forever. What can Claude do about that in Outlook, and will its replies sound like me?**

The Claude for Outlook add-in handles three jobs that fit your situation. It can triage unread mail, it can summarize long threads, and it can draft replies. On the question of tone, Claude can write those replies in your own voice, with one condition: you have to let Claude learn your voice first. That step is your choice. Any reply that Claude drafts stays unsent in the Outlook compose pane. Anthropic's changelog lists the add-in as generally available on all paid plans.